A startup sells competitor briefings that an agent researches on the web. Each report is slow and costly, and the founders would accept slightly thinner reports for faster delivery.

Showing the model elapsed time fits this case. It adds a "Time matters here" sentence to the task and a clock like `[elapsed 252s]` before every request. Anthropic tested it on DRACO, a deep research benchmark of 100 tasks in 10 domains, scored from 0 to 100 against expert-written rubrics. The agent was a single Claude Opus 5.5 on the Claude API at `medium` effort, that model's default.

On the typical task, the median across tasks, time fell 47% and cost fell 60%. Average cost went from $1.13 to $0.44 per task. The score dropped 4.1 points, with a 95% interval of 2.9 to 5.2 lower, which is the quality loss the founders need to weigh.